Iterative refinement is an advanced technique for reducing hallucinations (incorrect or context-inconsistent text) when working with Claude. It takes Claude's outputs and uses them as inputs for follow-up prompts. Those follow-ups ask Claude to verify its previous statements or to expand on them, a process that can catch inconsistencies and correct them.